Marcus, a financial analyst, likes to message Claude one-on-one in Slack instead of posting in the team channel. He assumes that all Slack activity draws on the company's shared balance, so he is puzzled to find it counting toward his own limits.

Claude Tag, the way teams work with Claude inside Slack (in beta on the Team and Enterprise plans), treats the places differently. In direct messages and the assistant panel, Claude carries the member's own account capabilities, and the usage counts against the member's own seat and its limits, not the Claude Tag balance.

Channels work the other way. There Claude acts under its own identity with the access attached to the channel's scope, and usage is billed to the organization. In his direct messages, Marcus gets what his own account can do and spends from his own seat.